**My plan: a scheduled script that calls `handle_item()` every few minutes to fetch the next Claude Managed Agents job for my self-hosted environment. Workable?**

Not as described, because `EnvironmentWorker.handle_item()` can't fetch anything. It services one work item that has already been claimed, and it never polls the queue, so your script would have nothing claiming jobs.

Swapping in a claim-one-and-exit method isn't possible either, since `EnvironmentWorker` has no `run_one()`. Claiming is done in two places: by `.run()`, the always-on loop that continues until cancelled, or by the mid-level poller. If a continuously running worker is acceptable, `.run()` covers polling, dispatch and tool execution together. If you want claiming separated from execution, claim with the mid-level poller and then service the claimed item with `handle_item()`.